An operations engineer at a freight-forwarding firm is writing a maintenance runbook for the VM that links the shipment-tracking MCP server to Claude. His draft pastes in commands for replacing the token and refreshing the certificate, but it never says where on the host to run them.

For a Docker Compose deployment of MCP tunnels on Claude Platform (research preview), both upgrade tasks, tunnel token rotation and certificate renewal, are run from inside the `mcp-tunnel/` deployment directory. That directory holds `docker-compose.yaml` and the `data/` folder, and the commands use relative paths such as `data/tunnel-token` and `data/tls.crt`. Each runbook entry should begin by changing into it. A certificate renewal with programmatic access, for example, reads:

```bash
cd mcp-tunnel
docker compose run --rm setup renew-cert --output=dir:/data
```

The same starting directory applies to the manual flow's `openssl` commands.